**Q: Lokalise is just a tool for developers and product managers, isn't it? I assumed big companies went elsewhere.**

That describes its earlier audience, but the customer base has since widened. According to the Lokalise case study on claude.com, the localization platform evolved from serving developers and product managers to supporting enterprises across technology, financial services and healthcare. It also supports startups that are entering new markets. So the range runs from young companies expanding abroad to enterprises in those three industries. Lokalise, which was founded in Europe, helps these businesses deliver content in multiple languages, and it uses Claude to power its AI translation engine.